**`self` roster with workflows disabled (Claude Managed Agents, beta)**

A `self` roster lets a Claude Managed Agents agent delegate to copies of itself. When one question needs many sources or files read, a question-answering agent can use it for the reading, with `workflows` set to `{"type": "disabled"}` and no workflow-run sentence in the `system` prompt. Only a question that spans hundreds of documents keeps workflows on. In the Python SDK:

```python
agent = client.beta.agents.create(
    name="Document Q&A",
    model="claude-opus-5-6",
    system="Answer each question yourself. When it needs many files read, delegate the reading to copies of yourself.",
    multiagent={"type": "multiagent_20261001",
                "subagents": {"type": "enabled", "predefined_agents": [{"type": "self"}]},
                "workflows": {"type": "disabled"}},
)
```